At a travel booking company, an engineer narrows a broad rule so that Claude can reach only the fares host. The edit comes back with `409`. A colleague had already created exactly that narrow rule, so she assumes the broad one no longer matters.

It still matters. In the Claude Tag API, a beta for Claude Enterprise organizations only (`anthropic-beta: experimental-claude-tag-2026-10-21`), these rules are a Bundle's domain entries. An update refused with `domain_already_exists` would have given her entry the same `match` and `action` as another entry in the Bundle. Her entry goes on allowing or blocking whatever it did before, so the broad access remains.

She should look at the entry whose ID is in `error.details.domain_id`. If that entry replaces hers, she deletes the one she tried to update. Here the colleague's narrow rule does replace it, so the broad entry gets deleted.